**PE Partner program (Anthropic)**

The PE Partner program is an Anthropic program in which the company partners with private equity firms, the "PE" in its name. Its stated purpose is to drive Claude adoption and success in the portfolios of those firms. The partner in the relationship is the private equity firm itself, and the companies where Claude adoption is meant to happen are the ones that the firm holds in its portfolio.